**I locked down `ALLOWED_ORIGINS` on the MCP Inspector, so nothing unauthorized can call the backend now, correct?**

That covers only part of it. In MCP Inspector v2, `ALLOWED_ORIGINS` is an origin allow-list that keeps other web pages from driving the backend. The check depends on the request carrying an `Origin` header. A request without one, such as a call from curl, a script or any other non-browser client, bypasses the origin check altogether. Against those clients the real guard is the API token, the bearer token that every `/api/*` route requires in the `x-mcp-remote-auth` header. Keep token auth on even with a tight origin list, since the backend can start stdio processes on request.